**How to get more reasoning after tool results (Claude Messages API, Python SDK)**

Interleaved thinking is reasoning that Claude does between tool calls: a tool returns, and Claude can think about the result before it calls another tool or answers. These steps use Claude Opus 5.6.

1. **Start from the default.** Interleaved thinking belongs to adaptive thinking, under which Claude determines when a result needs more thought. The Messages API has it on by default. In Managed Agents it is always on, because that product sets adaptive thinking itself.

2. **Make the thinking readable.** Request summarized thinking, and print the thinking blocks of every response in the loop. Here `tools` and `messages` hold your tool definitions and the conversation so far.

```python
client = anthropic.Anthropic()

response = client.messages.create(
    model="claude-opus-5-6",
    max_tokens=16000,
    thinking={"type": "adaptive", "display": "summarized"},
    tools=tools,
    messages=messages,
)

for block in response.content:
    if block.type == "thinking" and block.thinking:
        print(f"Thinking: {block.thinking}")
```

3. **Expect some gaps.** On models that interleave, Claude Opus 5.6 among them, thinking is often skipped when the next call is obvious.

4. **Pick a lever when Claude moves on too fast.** One option is a higher effort setting. The other is an instruction in the system prompt:

```text
After each tool result, reflect on what it shows and plan your next step before you act.
```

5. **Account for the extra rounds.** Every round of thinking appears on the bill in two ways. It is charged as output when Claude produces it, and then as input for the remainder of the turn.